"Bucket not found" is a common issue in Zoom Video SDK BYOS (Bring Your Own Storage), the feature that stores cloud recordings directly in your Amazon S3 bucket. According to the BYOS guide in the partner-built Zoom plugin of Anthropic's knowledge-work-plugins repository, the cause is a wrong region or a wrong bucket name. The fix is to verify that the bucket name and the region match exactly.